Email threads, complete holdings tables and an estate look-back are bulky, and keeping them out of the main Claude's context lets it build a meeting prep document from a compact block for each system. Running all the extraction simultaneously, instead of one step after another in its own reasoning, is the second goal. Those two aims explain why `/pre-meeting`, in Anthropic's Claude for Financial Advisors plugin, hands its reads to `claude-for-financial-advisors:source-extract` subagents and does not make the tool calls directly.